A two-person DevOps team at a ticketing startup discovers that their proxy's service account belongs to a group that gives root. Andre proposes deleting the old setup tonight and building a replacement tomorrow.

He is half right. Claude Code's self-hosted Agent Proxy can't be updated in place when its account has `sudo` or a root-granting group, and a proxy that misses any in-place condition gets replaced by a new proxy on a machine of its own.

Deleting first is the mistake. The team should keep the old Agent Proxy running, with its account, files, and key, until a runner's session has worked through the new one.

One exception applies: the advice to keep the old proxy running doesn't hold if that proxy may be exposed. An exposed Agent Proxy machine is handled as an incident instead.